Creating status updates and flagging stale features are examples of recurring product ops. Claude takes on work of this kind when a scheduled agent is paired with a connector to the team's product management data, according to a listing in the Claude marketplace. The connector in question is the Productboard connector, which needs a workspace admin to turn on MCP access first.